**Q: Claude finished my changes in Cowork, tried to push, and hit this. What do I do?**

```text
remote: Cowork blocked this request: only git clone, git fetch and plain downloads from GitHub work here, not git push, other uploads or Git LFS. To push or upload, use a terminal on your own computer.
```

A: That line is what a blocked `git push` prints in a Cowork task, where `github.com` is download-only. Have Claude make the changes in a folder you connected to the task. Then open a terminal on your own computer, go to that folder, review the changes, and commit and push them yourself. The block doesn't apply with **Any website** or **All domains** selected, or when your organization deploys Claude Desktop with its own model provider.